**Having a fast model consult a smarter one**

*Can a quick model ask a more capable model for input partway through a response, or must I orchestrate that myself?*

The Claude API offers the advisor tool for this. It involves two roles. The executor is the faster model producing the response, and the advisor is a higher-intelligence model that the executor can consult. The consultation happens mid-generation, while the executor is still working on its output. The advisor tool is one of the server tools, the group that runs on Anthropic's infrastructure, so your application doesn't need handler code to carry out the consultation the way it would for a client tool.